About 12 credits buys a Nano Banana image edit, while a Seedance video costs about 250-500 credits. Passing a wrong edit automatically into video generation burns 50× the cost, by the account of the `quickdesign` skill for Claude. To prevent that, the skill has Claude display the `nano-banana-2` edit and hold until the user approves it visually, and only then use it as a reference for Seedance 2.0 R2V. Auto mode leaves this approval step fully in place.